The `report_findings` description makes the call terminal. In Anthropic's orchestration mode example for the Claude API (Python SDK, `claude-opus-5-6`), each subagent, a parallel agent assigned one subtask, receives the tool with this text:

```python
"description": (
    "Report the final findings for your subtask. Call this exactly once, when you are "
    "done investigating; it ends your task."
),
```

The wording sets three rules: one call only, made after the investigation is finished, with the task ending at that point. The tool's purpose is to bring subagent results back as structured JSON instead of prose.